# Design note: what archiving a Claude project does and does not do

Archiving is an organizing tool for classic Claude projects. It suits work that is complete, or inactive but possibly worth consulting again. To archive, open the project, click the "..." button in the upper right corner and confirm.

**What changes.** The project's position changes: it appears at the bottom of the main projects list and in the archived projects tab on the Projects page. Deletion also becomes unavailable, since an archived project has to be unarchived before it can be deleted.

**What stays.** Conversations remain accessible. For projects shared on Team or Enterprise plans, every member, every permission level and the project knowledge are kept, and unarchiving restores them exactly as they were.

**Consequence for access.** Because archiving neither resets permissions nor removes members, it is the wrong tool for cutting someone off. Use the project's sharing settings. The sharing menu displays all current members and their permission levels. Selecting a new role there changes what a member can do, and the project creator can click a member's current role and choose "Remove access" to end it entirely.

**Reversal.** An archived project can be reactivated in either of two places. From the archived projects tab, click the project's "..." button and pick "Unarchive." From the project itself, click "..." in the upper right corner and confirm.

**Contrast with deletion.** A deleted project, with its chats, files and instructions, can't be restored. If you might need the project again, archive it instead.